**Reading `evaluated_permission`: allowed, asked and denied calls**

In Claude Managed Agents, `evaluated_permission` is the first thing to read on an `agent.custom_tool_use` event, the event that asks your application to execute a custom tool.

- With `allow`, run the tool and send `user.custom_tool_result`.
- With `ask`, send a `user.tool_confirmation`, and run the tool only after you have approved the call.
- With a denied call, do neither step of execution: leave the tool unrun and send no result.